Before adding a testing plugin for his team, a platform engineer named Tomasz wants to know which outside address it talks to when it fetches recorded test results. He keeps a short internal note on each tool the developers use, and the host name belongs in it.

For the Cypress plugin in the Claude marketplace, the address is given under "What's included" on the plugin's listing. The plugin includes a connector named Cypress Cloud, and that connector connects to `mcp.cypress.io`. A connector is the part of the plugin that links Claude to an outside service, here Cypress Cloud, where test results can be seen and used to manage a test suite. Tomasz records the connector's name and host, and notes that it is listed alongside the plugin's six skills as a separate item.